A freelancer is hired for two days to connect a yoga studio's class-description tool to the Claude API using its Google identity. She emails the client in advance so that no missing access stalls the work.

Her list comes from the prerequisites of Workload Identity Federation from Google Cloud, in which a Google-signed token is exchanged for a short-lived Claude API access token. First, there must be a Google Cloud project with the workload running on Cloud Run, Cloud Functions, App Engine, Compute Engine, or Google Kubernetes Engine (GKE). Second, a user-managed Google service account has to be attached to that workload, and the Compute Engine default service account does not qualify. Third, she needs permission in the Claude Console to create service accounts, federation issuers, and federation rules for the studio's Anthropic organization. Google Cloud access covers only the first two items.